**I told my team that fast mode for Claude Opus 5.5 is a regular, fully released feature wherever the model runs. Was I right?**

Two parts of that need correcting. Fast mode became available for Claude Opus 5.5 (`claude-opus-5-5`) on September 22, 2026, the day the model launched, but its status was research preview. The platform it was announced for was the Claude API.

The model itself had a wider launch: besides the Claude API, it was offered on Claude in Amazon Bedrock, Claude Platform on AWS, Claude Models on Google Cloud (Google managed) and Claude in Microsoft Foundry. That list describes where Claude Opus 5.5 ran, not where fast mode was offered.